On Dec 21, 2026, the Claude changelog gained an entry, listed for individual accounts, about having Claude design 3D models of objects that people want to make. Anthropic released the capability as a beta and marked the entry accordingly. The headline of the entry gave the feature its name: "Introducing Claude 3D Builds, now in beta."